**Q: If I deploy the Managed Agents TypeScript MCP server over HTTP and give someone the bearer token, what can they actually do with it?**

A lot, unless you restrict it. The README of the `managed-agents/mcp-server-typescript` quickstart in anthropics/claude-quickstarts warns that the HTTP server's bearer token lets its holder list, read and run every agent in the workspace that the server's Anthropic credentials belong to. The bill goes to those credentials. Two settings in `.env.example` narrow that: `ALLOWED_AGENT_IDS`, a comma-separated list of agent IDs to set before you deploy, and `ALLOWED_HOSTS`, the public hostname that clients will use. The quickstart's `skill.md` covers the rest under "What the token can reach".